**Artifacts in Claude for Legal**

In Claude for Legal, an artifact is an interactive tool, such as a tracker or a dashboard, made for a specific legal task. Anthropic's changelog on claude.com announced a gallery of these tools in an entry titled "Claude for Legal gets a gallery of artifacts." The entry is filed under the product Claude, the feature Artifacts and the department Legal.

The announcement names six task-specific artifacts in the gallery:

- Cite check
- Jurisdiction survey matrix
- Matter board
- Playbook deviation board
- Regulatory horizon scan
- Tabular review

Two properties run across the gallery. The first concerns how an artifact starts: each one opens with an example. A user who opens Matter board or Tabular review can therefore see how the work comes together before adding anything, and can then adapt the example with their own data and connectors.

The second property concerns what an artifact produces. According to Anthropic, "each answer or output links to its source." This holds for answers and for other outputs alike, so a result comes with a link back to the material it rests on.

The changelog's one-line summary of the release reads: "Interactive tools for specific legal tasks, each opening with an example you can adapt with your own data and connectors."